# Decision guide: base64, URL or file ID for images and PDFs on the Claude API

An image block or a document block (the block that holds a PDF) tells the Claude API where its file comes from through a `source` field. The `type` inside `source` is `"url"` for a public URL, `"file"` for a file ID from the Files API, or `"base64"` for the file itself encoded as text in the request. The right choice depends on where the file lives, how big it is and how many requests include it. Work through three questions in order and stop at the first that applies.

**1. Is the file at a public URL?** Send it by URL.

**2. With no public URL, is the file large, or does it go in many requests?** Upload it once with the Files API, which stores the file and hands back a file ID, a short string that names what was stored. For an image in Python, where `client` is your API client:

```python
with open("vision-example.jpg", "rb") as f:
    uploaded = client.files.upload(
        file=("vision-example.jpg", f, "image/jpeg"),
    )

image_block = {
    "type": "image",
    "source": {"type": "file", "file_id": uploaded.id},
}
```

The ID stands in for the image in each request.

**3. Does neither case apply?** Send the file as base64.

Base64 comes last because it places the entire file in every request that uses it. A private 80-page contract that a lawyer asks many questions about has no public URL, is large and is reused, so it lands on question 2. A small local picture needed for one question passes through to question 3.